The migration checklist for Claude Haiku 5.5 covers code that calls the Messages API. Its items, such as replacing the model ID and removing sampling parameters, are changes to make in that code. Claude Managed Agents falls outside its scope: an agent built on that product moves by following the Managed Agents steps for moving an agent to a new model.